**Should I retry a transcripts_support failure?**

*Attach returned `storage_verification_failed`, and `failed_checks` has one object with `check` set to `transcripts_support`. Worth sending again?*

That depends on where your bucket is. This 400 error comes from the Admin API's External Storage attach request for Enterprise Frontier Safeguards (in beta) when it refuses the bucket given in `transcripts_storage`.

- **Amazon S3:** resending won't help. Read the object's `message` for the reason, and see the "Troubleshooting for customer-owned storage" guide for what to do.
- **Google Cloud Storage:** carry out what the object's `message` says, and then submit the request again.